**Q: We already pay for JetBrains AI. Claude Agent is a paid add-on on top of that, isn't it?**

No. According to Anthropic's case study on JetBrains, Claude Agent is included in the JetBrains AI subscription at no extra cost. It comes alongside Junie, the first-party coding agent that JetBrains launched in April 2025. One unified subscription covers both agents, so developers can choose which of them to use in their work. Claude Agent, which is built on Anthropic's Claude Agent SDK, was the first third-party coding agent that JetBrains offered directly inside the IDE, and it needs no additional subscription or plugin.